**Q: If I switch to a self-hosted sandbox in Claude Managed Agents, does that mean the whole agent service runs on my servers?**

No, only the sandbox moves. A self-hosted sandbox, a beta feature of Claude Managed Agents, takes the agent's tool execution out of Anthropic-managed cloud sandboxes and puts it in infrastructure you control. Tool execution, files, and network egress live on your side, and Anthropic continues to run the agent itself.

What you are describing is a separate option with a similar name: self-hosted Claude Managed Agents. That one runs the entire Managed Agents service on your own infrastructure, not just the sandboxes. If your goal is to have commands run and files written on your machines while Anthropic operates the agent, self-hosted sandboxes are the fit.